Setup is finished at an orchard-management startup: a script has defined the assistant's model, prompt and tools, has described where it runs, and has stored two identifiers. The request handler now has to begin actual work with them, without restating any of those definitions.

In Claude Managed Agents (beta), that work is a session, which refers to an agent and an environment created beforehand. Agents are persistent, meant to be created once and referenced by ID. The Anthropic Rust SDK takes both IDs on `SessionCreateParams::builder()`, the agent's through `.agent(...)` and the environment's through `.environment_id(...)`:

```rust
use anthropic::types::beta::sessions::SessionCreateParams;

let params = SessionCreateParams::builder()
    .agent(&agent_id)
    .environment_id(&environment_id)
    .build();
let session = client.beta().sessions().create(params).await?;
```

The two names are not symmetrical: the agent method is `.agent`, and only the environment method ends in `_id`.